**Q: I sent a GitHub token when I created my Claude Managed Agents deployment, and the response came back without it. Was it dropped? Can I read it back later?**

Its absence from the response is expected, and you can't read it back. In the Claude Managed Agents beta, a GitHub repository's `authorization_token` is write-only and is never returned.

The `resources` array in the returned deployment object lists what is attached to sessions created from the deployment, with entry types `github_repository`, `file` and `memory_store`. It echoes your input minus write-only credentials. A repository entry comes back with `type`, `url` and the optional `checkout` and `mount_path` fields, but no token. On input to `POST /v1/deployments`, the token is used to clone the repository; private repositories require it, and public ones can omit it.